Tool search lets Claude look through a large tool set on the Claude API and load just the schemas that are relevant to the request. The full set of schemas therefore does not have to sit in context upfront. Definitions that Claude loads are appended, not swapped in for others. Because the existing prefix is unchanged by an append, the prompt cache stays valid, whereas adding or removing tools directly mid-session would invalidate it.